**Q: We're retiring an agent in Claude Managed Agents in favor of a new one. What exactly stops working at the moment we archive the old one?**

Two things stop: changing the agent and starting sessions on it. After `POST /v1/agents/{id}/archive`, the agent is read-only and new sessions cannot reference it. Sessions that are already using it are not cut off and continue to run.

Archiving is permanent, with no unarchive, so the block on new sessions never lifts. Switch every caller that creates sessions over to the new agent's ID before archiving the old one. If the replacement is conceptually the same agent with a better prompt or an extra tool, update it with `POST /v1/agents/{id}` instead. That creates a new version under the same ID and needs no archiving.